**After `setMcpServers()` resolves in the TypeScript Agent SDK, do I have to wait before Claude can use the new tools? And what does it return?**

No extra wait is needed. The promise resolves only after the newly added stdio, HTTP and SSE servers have either connected or failed, so tools from the servers that connected are available on the next turn. The resolved value is a `McpSetServersResult`:

```typescript
type McpSetServersResult = {
  added: string[];
  removed: string[];
  errors: Record<string, string>;
};
```

`added` and `removed` are arrays of strings that list servers, while `errors` is a record of string values. Resolution can mean failure as well as success, so read `errors` before assuming that every server you passed is working.